A request for 15 minutes is the sample ending of an outreach call, chosen as an ask that is single, specific and low-friction. Before reaching it, the caller gives a name and company, raises the specific hook at once, and explains why the conversation deserves the prospect's time at this moment by tying it to a concrete outcome. These steps are the Opening, Value Bridge and Ask of the call script laid out in the formats guide of the Common Room plugin's compose-outreach skill.